Metrics-review, a skill in Anthropic's Product Management plugin (repository anthropics/knowledge-work-plugins), lists four situations in which it should be used. The first is running a metrics review on a weekly, monthly or quarterly basis. The others are investigating a sudden spike or drop, comparing performance against targets, and turning raw numbers into a scorecard that comes with recommended actions.